**Design note: the LLM judge in the Claude Cookbook RAG guide**

An LLM judge is a model asked to grade another answer. The Claude Cookbook guide on retrieval augmented generation (RAG) uses Claude Sonnet 5.5 in this role through the `anthropic` Python library.

*Grading rules.* The prompt supplies three things: the question, the correct answer and the generated answer. It directs the judge to weigh substance and to disregard small changes in wording, so two answers saying essentially the same thing count as a match. Two conditions force a failing grade: a critical piece of information missing from the generated answer, or a direct contradiction with the correct answer.

*Reply format.* The judge is asked for XML in which the explanation precedes the verdict:

```xml
<evaluation>
<content>
<explanation>Your explanation here</explanation>
<is_correct>true/false</is_correct>
</content>
</evaluation>
```

*The request.* The closing tag doubles as a stop sequence, a string at which generation halts:

```python
response = client.messages.create(
    model="claude-sonnet-5-5",
    max_tokens=1500,
    messages=[{"role": "user", "content": prompt}],
    stop_sequences=["</evaluation>"],
)
```

*Reading the verdict.* With the reply's text held in `response_text`, a regular expression extracts one element:

```python
match = re.search(r"<is_correct>(.*?)</is_correct>", response_text, re.DOTALL)
is_correct = match.group(1).strip().lower() == "true"
```

The code avoids depending on a fixed XML root element, because a reply from Claude Sonnet 5.5 may include the opening `<evaluation>` tag or a short preamble. Searching for `<is_correct>` directly works in either case.